**Handover memo: reading archived local session transcripts**

To the analyst taking over our archive of local session transcripts, which we export with the Claude Compliance API. A local session is one that runs on a user's machine.

**Know the population.** Transcripts come from the content endpoints, the group that also serves chats, files, projects, project attachments, and remote session transcripts. Those endpoints serve Claude Enterprise data and nothing else. The Activity Feed has a different scope, since it reports administrative and resource events organization-wide, so do not expect the two to describe the same set of things.

**Do not read the transcript as a record of the machine.** Whatever happens on the device and is never sent to Anthropic is absent. If a folder held ten files and Claude read one, the other nine are outside the Compliance API.

**Expect the setup to be missing.** You will see tool activity, but not the tool definitions or the MCP server configuration behind it. That holds for remote transcripts too. Specific to local transcripts, the system prompt is replaced by a marker message, and `text` blocks come without citation metadata. None of these gaps means that our exporter dropped a field.

**Keep the provenance metadata with the records.** For chain of custody, everything we export is stored alongside four items:

- the endpoint it came from
- the query parameters of the request
- the timestamp of the run
- a content hash computed for each record

Any new export job you add should write the same four items.